Some token sources cannot supply a new JWT before each Workload Identity Federation exchange, so Claude API workloads relying on them hit `jti_reused`, the failure for presenting a single-use token again. One final option exists, and it acts on the whole federation issuer (the identity provider registered with your organization): all rules under that issuer lose replay protection. Reserved as a last resort, the change is to disable the issuer's `check_jti`.